The credential search is the first step in moving Claude API calls out of `limited` sandboxes in Claude Managed Agents (beta). Run it across the files, repositories, agent prompts and deployments that sessions use, with these strings:

| Credential | Search strings |
| --- | --- |
| API keys, Claude Code routine tokens | `ANTHROPIC_API_KEY`, `sk-ant-`, `claude_code/routines` |
| Claude API access tokens | `ANTHROPIC_AUTH_TOKEN`, `ANTHROPIC_PROFILE`, `fdrl_` |
| Self-hosted worker credentials | `ANTHROPIC_ENVIRONMENT_KEY`, `ANTHROPIC_WORK_SECRET` |

Vault credentials need checking too, for API keys from any Claude organization. Then locate the sandbox code that calls the Claude API with each key.